**Three cloud vendors, six PHP classes for Claude**

Knowing the vendor is not always enough to pick a client in the Anthropic PHP SDK, because each platform has its own class. Microsoft is the simple case: Foundry uses `Anthropic\Foundry\Client`. Google has two offerings of Claude Models on Google Cloud, where Google managed takes `Anthropic\Vertex\Client` and Anthropic managed takes the beta `Anthropic\GoogleCloud\Client`. Amazon has three options. Bedrock's `bedrock-mantle` maps to `Anthropic\Bedrock\MantleClient`, Bedrock's `bedrock-runtime` maps to `Anthropic\Bedrock\Client`, and Claude Platform on AWS maps to the beta `Anthropic\Aws\Client`.